Lena sells handmade ceramics and has just uploaded three spreadsheet files to Claude for tax prep: one from her accounting software, one from PayPal and one from Stripe. She is curious which parts of them actually get read.

For uploaded CSVs, the tax-season-organizer skill in Anthropic's small-business plugin tells Claude to look for a specific set of columns in each kind of file:

- P&L (profit and loss report): `Description`, `Amount` and `Type`, where the type is Income or Expense
- PayPal export: `Name`, `Type`, `Amount`, `Date` and `Transaction ID`
- Stripe export: `Description`, `Amount`, `Created date` and `Status`

The skill notes that names vary by export, so Lena's headers may differ from these. Uploads like hers are the skill's fallback for when a connector, the live link to a tool, is unavailable.